After restricting network access for a logistics dashboard's agents, a developer saw every new session fail with a 400 error. The lead agent used no outside services, but its shipment-tracking helper connected to an MCP server.

Claude Managed Agents (beta) checks this when a session uses a `limited` environment. Session creation fails with a 400 error if an agent declares an MCP server whose host is not in the environment's `allowed_hosts`. The check covers the agent that the session runs and every saved agent listed in `predefined_agents` under `subagents` or `workflows`, so the helper's server counted.

Two fixes are available. The developer can add the tracking server's host to `allowed_hosts`, or set `allow_mcp_servers` to `true` in the environment's networking, which turns the check off.